**How do I revoke Anthropic's access to our Enterprise Frontier Safeguards bucket without losing the bucket?**

Remove only the seven IAM roles and their policies, after reading "Stop using your bucket" in the Enterprise Frontier Safeguards (EFS) documentation. Use the region and variable values you originally applied with:

```bash
AWS_REGION=us-east-1 terraform destroy "-target=aws_iam_role.anthropic" \
  "-target=aws_iam_role.transcripts_and_review" \
  -var "bucket_name=<bucket name>" -var "organization_id=<organization id>" \
  -var "region=us-east-1"
```

Pass `user_profile_id` too if you applied with it. Terraform's warnings about `-target` are expected.

The bucket, its lifecycle rules and the KMS key remain. Transcripts and review files keep expiring on schedule, while retained data stays until you delete it yourself. Running `terraform apply` later with identical values brings the roles back.